# Troubleshooting: After Deleting a Telemetry Destination on Google Cloud (Anthropic Managed)

A telemetry destination is a target to which the Claude API sends the spans of the workspaces it covers. On Google Cloud (Anthropic managed), this request deletes one, authenticating with an access token from `gcloud auth application-default print-access-token`:

```bash
curl https://claude.googleapis.com/v1/projects/$ANTHROPIC_GOOGLE_CLOUD_PROJECT/locations/global/claudeOrganization/invoke/v1/organizations/telemetry_destinations/$DESTINATION_ID \
    -X DELETE \
    -H 'anthropic-version: 2026-10-21' \
    -H "Authorization: Bearer $(gcloud auth application-default print-access-token)"
```

**Symptom: a workspace's spans still arrive at a different destination.**
This is expected. Deletion stops delivery to the deleted destination only. Any other destination that covers the same workspace goes on receiving its spans, so stopping delivery there through deletion takes a separate call with that destination's ID.

**Symptom: the destination can no longer be read and is missing from the list.**
That is how a deleted destination behaves. It can be neither read nor listed.

**Symptom: the wrong destination was deleted.**
Restoring it is not possible, and its workspace list was deleted with it. The API no longer sends spans to it, although workspaces that other destinations also cover still have their spans delivered to those destinations.

**Symptom: it is unclear which destination the call removed.**
Look at the 200 response body. Its `telemetry_destination_id` field gives the `tdst_...` ID of the deleted destination, next to a `type` of `"telemetry_destination_deleted"`.